Connected apps and notifications switched on are the two things to have in place before handing off a larger goal. A person may have a prompt written and ready, such as one asking for help reaching 200 webinar sign-ups, but the time to send it is after both are set up. This order applies to prompts for Claude Duet, the proactive agent that keeps work moving after a person steps away.